Kwame, a machine learning engineer, has an active goal in Claude Code that waits on a training job running in the background for several hours. A status check every half hour is more than he needs.

By default, background work can keep an active goal waiting for `30` minutes before Claude Code asks Claude to check on it. In Claude Code v2.1.234 or later, `CLAUDE_CODE_GOAL_CHECKIN_MINUTES` changes that wait. Kwame picks two hours:

```bash
export CLAUDE_CODE_GOAL_CHECKIN_MINUTES=120
claude
```

Setting `0` turns check-ins off entirely. The value must be whole minutes in plain digits, and the maximum is `10080`, which is one week. Claude Code treats anything else, such as `2h`, `1.5` or `20000`, as unset and falls back to the default of `30`.